Picking which powerful model should guide a cheaper one is the last open decision for a solo developer whose app plans home renovation projects step by step. She favors Claude Opus 5.6 and wants to know whether that choice has any data retention condition.

The feature is the advisor tool, in beta, where an executor model consults an advisor model mid-generation. It is eligible for zero data retention (ZDR), but restrictions apply to Covered Models. These models, Claude Opus 5.6 among them, require 30-day data retention unless the organization qualifies to use them with ZDR. The rule also holds when the Covered Model is the advisor, and the request fails if the organization or workspace doesn't meet it.

She checks whether her workspace meets the requirement. If it can't, Claude Opus 5.5 is the alternative: it isn't a Covered Model, and it can advise the same executors.